At a university research lab, the administrator wants one set of Claude Code rules for staff engineers and another for graduate students. Both teams already exist as groups in Google Workspace, so she expected sign-in to carry that membership along.

It doesn't: Google id_tokens have no `groups` claim. Group-based policies in `managed.policies` of Claude apps gateway therefore need one more setting when Google Workspace is the identity provider. Configuring `oidc.google_groups` in `gateway.yaml` makes the gateway look up each user's groups through the Admin SDK Directory API, using a service account with domain-wide delegation.

If she can't set up that lookup, policies should match on `email_domain` instead, which distinguishes users by the domain of their email address rather than by group.